A managed policy CLAUDE.md is a file that administrators place at the managed policy path to give Claude organization-wide behavioral guidance in Claude Code. It differs from most other admin controls in two ways. It is a file rather than a setting key, and its content is guidance for Claude rather than a rule that the Claude Code client enforces. Allowing or denying specific tools and commands is the job of permission rules instead.